Three kinds of file from held-out eval cases are off limits to the session proposing changes to a Claude app during a hillclimb (iterative improvement scored on an eval): the transcript, the artifact and the judge's explanation. That session does not open them, quote from them or copy them into a page. When such test-split evidence needs to be reachable from an extra hillclimb results page, built in addition to `report.html`, the page links the file instead.